**Q: We've built a model that recommends products to shoppers, and I'm about to run the disclosure through the ip-legal plugin's invention screen. What could get an AI invention like ours flagged on eligibility?**

It depends on what the claim covers. Under Screen 3, the check for US § 101 subject-matter eligibility, the `/ip-legal:invention-intake` skill from Anthropic's claude-for-legal repository red-flags (🔴) an AI/ML invention when the claim is to the function, such as recommend, classify or predict, without the specific technical means that improves how the computer performs that function. A disclosure saying only that the model recommends products fits that pattern. One that describes the technical means stands differently: the skill lists "specific technical means, not just results" among its green flags for software and AI.